**Q: I assumed a DM with Claude in Slack was just a private version of our team channel, with the same tools hooked up. It doesn't seem to have them. What's different?**

That assumption is the source of the mismatch. With Claude Tag, a one-to-one DM runs on your own Claude account rather than on the organization's agent. It also uses the connectors on your own Claude account instead of the channel connections. So what Claude can reach in your DM depends on your account's connectors, not on what the channel has. If you need something that comes from a channel's connections, mention `@Claude` in that channel. For the DM, look at the connectors on your own Claude account.